A graduate student studying group discussions has a Zoom bot whose call to start raw recording succeeds, and now he needs the sound and the picture of whoever is speaking delivered to his own code.

In the meeting-bots guide of the Zoom plugin (anthropics/knowledge-work-plugins), these lines come right after `StartRawRecording()` succeeds:

```cpp
GetAudioRawdataHelper()->subscribe(new AudioRawDataDelegate(), true);

IZoomSDKRenderer* renderer = nullptr;
createRenderer(&renderer, new VideoRawDataDelegate());
renderer->setRawDataResolution(ZoomSDKResolution_720P);
renderer->subscribe(activeSpeakerUserId, RAW_DATA_TYPE_VIDEO);
```

Audio takes one call: the audio raw data helper subscribes an `AudioRawDataDelegate`, the object whose callbacks receive the audio. Video takes three steps. `createRenderer` produces an `IZoomSDKRenderer` tied to a `VideoRawDataDelegate`, `setRawDataResolution` sets the resolution to `ZoomSDKResolution_720P`, and `subscribe` selects the user in `activeSpeakerUserId` with the type `RAW_DATA_TYPE_VIDEO`. Both the audio and video subscriptions belong in his bot.